Three services share the `classroom` namespace of an online-course platform on OpenShift: a video encoder, a grade exporter and a quiz builder. The quiz builder alone needs Claude, and the developer wants the other two kept out.

Workload Identity Federation (WIF) handles this through the federation rule, which matches the `sub` claim of a pod's projected service account token. On a self-managed Kubernetes cluster, that claim has the form `system:serviceaccount:<namespace>:<service-account>`. To pin the rule to one namespace and one service account, give `subject_prefix` the full value with no trailing `*`:

```json
"match": {
  "subject_prefix": "system:serviceaccount:classroom:quiz-builder",
  "audience": "https://api.anthropic.com"
}
```

A trailing `*` makes it a prefix match. A value such as `system:serviceaccount:classroom:*` fits only if every service account in the namespace should map to the same Anthropic service account. The pod's `serviceAccountToken` projection must carry the same audience as the rule.